In "Cooking with Claude: Building an SRE Incident Response Agent," an Anthropic webinar, a Skill is the part of the build that teaches the agent a team's runbook conventions. Viewers learn two steps for this: uploading the Skill, and attaching it to a Claude Managed Agent. The agent in question handles incident response for SRE, short for site reliability engineering.